# Troubleshooting: `forkSession()` throws in the TypeScript Agent SDK

**Symptom:** a call to `forkSession()` from `@anthropic-ai/claude-agent-sdk` throws instead of returning the new session's ID. The function copies a session's transcript into a new session, and it throws in the cases below.

### The session ID isn't a UUID

The first argument must be the session's UUID. A title or a tag is not a substitute. Take the `sessionId` value from `listSessions()`.

### The session can't be found

Check `options.dir`, the optional project directory path. Confirm that it names the project the session belongs to, or remove it. With `dir` left at its default of `undefined`, `forkSession()` searches all project directories, as `renameSession()` and `tagSession()` also do. `getSessionInfo()` returns `undefined` for a session it can't find, which makes it a useful check.

### The session has no messages

An empty session can't be forked.

### `upToMessageId` matches nothing in the transcript

This option marks the last message to copy, and that message is included in the fork. Its value must be the `uuid` of a message in the transcript: either one returned by `getSessionMessages()` or one that you set on a streamed `SDKUserMessage`. If you meant to copy the whole transcript, omit the option.

The function below tests for the last three causes before forking:

```typescript
import { forkSession, getSessionInfo, getSessionMessages } from "@anthropic-ai/claude-agent-sdk";

async function checkedFork(sessionId: string, messageId: string) {
  if (!(await getSessionInfo(sessionId))) throw new Error("Session not found");

  const messages = await getSessionMessages(sessionId);
  if (messages.length === 0) throw new Error("Session has no messages");
  if (!messages.some((m) => m.uuid === messageId)) throw new Error("Unknown message uuid");

  return forkSession(sessionId, { upToMessageId: messageId });
}
```